**I thought the uploads area in a Claude agent sandbox was flat, so I've been naming things like `src_main.py`. Is that necessary?**

No, you can drop that workaround. Claude Managed Agents (beta) accepts nested values for `mount_path`, the destination you set for each file in a session's `resources` array. A value of `/src/main.py` results in `/mnt/session/uploads/src/main.py`, and the `src` directory is made for you automatically. Top-level and nested files can share one list, shown here for the Python SDK:

```python
resources = [
    {"type": "file", "file_id": "file_def456", "mount_path": "/config.json"},
    {"type": "file", "file_id": "file_ghi789", "mount_path": "/src/main.py"},
]
```

Each file still needs its own entry, and one session supports at most 500 files.